**How can I tell Anthropic's skills from custom ones in an agent version?**

*Hi all! I'm looking through the `skills` on my agent's versions and would like to separate the two kinds in a report. Which field should I check?*

Check `type`. In the example response for List Agent Versions, the beta Managed Agents endpoint `GET /v1/agents/{agent_id}/versions` of the Claude API, every `skills` entry has `skill_id`, `type` and `version`, and `type` is `"anthropic"` or `"custom"`:

```json
"skills": [
  { "skill_id": "xlsx", "type": "anthropic", "version": "1" },
  { "skill_id": "skill_011CZkZFNu9hAbo3jZPRgTmx", "type": "custom", "version": "2" }
]
```

Watch the data types: a skill's `version` is a string there, whereas the agent's own `version` is an integer.